Ingrid, a test automation engineer, often starts a side conversation in a terminal window that Claude opened during her main Claude Code session. Those side conversations never show up later when she browses saved conversations from her own terminal, so she has been digging IDs out of transcript file names.

An interactive session started inside another one is left out of the session picker in terminals she opened herself, and `claude --continue` skips it there. To see her next such session in the picker, she sets the environment variable `CLAUDE_CODE_FORCE_SESSION_PERSISTENCE=1` when she starts it:

```bash
CLAUDE_CODE_FORCE_SESSION_PERSISTENCE=1 claude
```

The variable concerns the session being started. For earlier ones that were saved, `claude --resume <session-id>` remains the way in. Sessions in a tmux server that Claude started already appear in the picker.